**Q: Setup checklist, please. Sending slow tool results later on the Claude Messages API: new schema, new header, new tool?**

Only a new tool. Async tools, where you answer a slow call with a `status: "running"` result and deliver the outcome afterwards, leave your custom tool's name, description and `input_schema` as they are. They also need no beta header of their own. What you add is the wait tool, declared in `tools` next to your existing definitions:

```json
"tools": [
  {
    "name": "run_tests",
    "description": "Run the test suite of one package. A run takes minutes.",
    "input_schema": { "type": "object", "properties": { "package": { "type": "string" } }, "required": ["package"] }
  },
  { "type": "wait_20261101", "name": "wait" }
]
```

Claude calls `wait` when it has nothing else to do or say until a result arrives, and your application answers that call.